About to click the create button in the Console, the founder of a craft-brewery ordering assistant plans to come back tomorrow for whatever key the notifications need. Her app runs on Claude Managed Agents, and she is registering the URL that Anthropic will POST to.

Tomorrow is too late. A Managed Agents webhook endpoint has a signing secret, 32 bytes with the prefix `whsec_`, and it is shown once, at creation. She should store it right then and expose it to her server as the environment variable `ANTHROPIC_WEBHOOK_SIGNING_KEY`. The verification method `client.beta.webhooks.unwrap()` reads the secret from there, so the Python client is built without arguments:

```python
import anthropic

client = anthropic.Anthropic()  # reads ANTHROPIC_WEBHOOK_SIGNING_KEY from env
```

The Console page where she registers the endpoint, Manage -> Webhooks, also supports rotating the secret.